A regulatory lawyer has spotted a gap in one skill of a Claude for Legal plugin and is ready to open that skill's file and start typing. Is there anything she should read first? The workflow notes in the contributing guide of Anthropic's anthropics/claude-for-legal repository say yes: read the plugin's `CLAUDE.md` before editing any skill in that plugin. `CLAUDE.md` is the plugin-level instruction file, distinct from each skill's own `SKILL.md`. The guide lists four parts of it that matter to an editor: the practice profile, the integrations table, the shared guardrails and the decision-posture statement. All of them shape what the skill should say and what it should omit. She opens `<plugin>/CLAUDE.md`, goes through those four parts, and only then edits `<plugin>/skills/<skill>/SKILL.md`.